**Q: I've got the MCP Inspector open in my browser. Which part should I focus on for debugging?**

Go to the Tools section, where most debugging of an MCP server takes place. It shows the tools your server provides, and when you select one, the inspector displays that tool's details along with input fields for testing it. In version 1's layout, those appear in the right panel; choosing a tool named `read_doc_contents`, for instance, gives you a `doc_id` field to fill in.

Version 1 needs a click on "List Tools" before the tools appear. Version 2, which the Python MCP SDK's `mcp dev` command now starts, lists them without that button.